**Outside text plus a long wait**

Whoever writes an email, files a ticket, affects a build log or publishes a web page may be able to put words in front of Claude once a tool returns that content. If those words are instructions trying to redirect Claude, the attack is indirect prompt injection, and no kind of tool is exempt from it. Add a long stretch of conversation between a call and its real result, and planted text becomes more likely to pass as that result. Tools with that delay are async tools on the Claude API.